Knowing that an AI model's knowledge is broad but frozen does not tell you how it fares in your particular field. To find out, list five items related to one of your tasks: a pair of stable mainstream topics, a pair of niche, local, recent, or fast-changing ones, and a single assumption outsiders tend to get wrong. Then question the model to probe its coverage, its staleness, and its default assumptions. Claude Academy's AI Capabilities and Limitations course names this exercise the Outsider Test.